**Question:** Prompt B cost more than prompt A on my Claude eval. Real difference or luck?

**Answer:** You can't tell until you know how much prompt A varies against itself. Run the incumbent (your current configuration) repeatedly with identical settings, note the spread in cost, and read B's result against that spread. In one measured cleanup, the cleaned-prompt configurations appeared pricier, but they fell inside the incumbent's own identical-config spread, measured later, so "it cost more" was within noise. What held up was a different statement: each landed above the ceiling of the 80% cost interval registered for it beforehand, missing the interval entirely. Report the claim that survives the noise, which in that case was that the predicted savings did not appear.